Grace is a release manager whose engineers sometimes ask Claude to ship changes before they have been reviewed. She wants a checklist to appear as soon as someone types a request to deploy.

The hookify plugin in Anthropic's claude-plugins-official repository supports this through `event: prompt` rules, which match the content of the user's prompt. The plugin's writing-hookify-rules skill labels this event type advanced. Its example uses a condition that checks the `user_prompt` field with the `contains` operator, a substring check:

```markdown
---
event: prompt
conditions:
  - field: user_prompt
    operator: contains
    pattern: deploy to production
---

Production deployment checklist:
- [ ] Tests passing?
- [ ] Reviewed by team?
- [ ] Monitoring ready?
```

The rule triggers when a prompt includes the phrase "deploy to production". Grace also needs the required `name` and `enabled` fields.